**Troubleshooting: Claude's answer is cut off or never starts**

*Symptom.* A Claude Messages API request with thinking returns a thinking block, but the answer is incomplete or absent.

*Cause.* Thinking is the reasoning Claude does ahead of its answer, and it counts toward `max_tokens`. A long stretch of thinking can consume the entire limit before any answer text begins.

*Where the limit is set.* The name depends on the SDK language:

| Language | Name |
|---|---|
| Python | `max_tokens` |
| PHP | `maxTokens` |
| Java | `.maxTokens()` |
| C# | `MaxTokens` |
| Go | `MaxTokens` |

*Fix 1: raise the limit.* A higher value leaves room for both the reasoning and the answer. Remember that thinking is billed in full as output tokens, even when none of its text appears in the response.

*Fix 2: lower effort.* Effort is the setting that controls how readily Claude thinks and how deep it goes. Reducing it suits routine requests that run too long or cost too much. If answers then turn shallow, raise it again. When only one turn is unusually hard or unusually routine, steer thinking from the prompt for that turn.

*Fix 3: continue the reasoning.* Resumable Messages let Claude carry the same reasoning forward in another request. This feature is in beta.

*Not the first move.* Disabling thinking may look like the direct cure, but just a few Claude models allow it, through `thinking: {"type": "disabled"}`. Try lower effort before reaching for that option.